**How an npm-based MCP server must start when a lockfile pins it**

Wrapping the launch in `cmd /c`, adding a further `npx` option, or starting `tsx` or `zx` in place of the server's own package all break the rules for lockfile pinning in the Claude plugin directory. The entry needs `"command": "npx"` with arguments that begin `"-y", "<package>@1.2.3"`. These rules are for organizations with Verified status, and they define the lockfile form for npm, which applies to MCP servers and leaves LSP servers uncovered.